Darnell staffs an internal help desk, and developers often message him that Claude Code "isn't working with AWS." He used to ask each of them to paste their shell profile and then read through it line by line.

For teams on Claude Platform on AWS, the Anthropic-operated Claude API that uses AWS authentication, there is a quicker first step. Running `/status` inside Claude Code is the fastest way to confirm that Claude Code is targeting Claude Platform on AWS at all. The output shows the resolved provider, meaning the one Claude Code actually selected. It also shows any explicitly configured workspace ID, region, base URL override and auth-skip setting.

Darnell now asks for the `/status` output first. If the `API provider` line does not read `Claude Platform on AWS`, he checks whether `CLAUDE_CODE_USE_ANTHROPIC_AWS` is set to `1` before looking at permissions.